**Q: I assumed the thing where Claude controls your screen was Mac-only. I'm on Windows with a Pro subscription. Am I left out?**

You're covered. Computer use, which lets Claude click, type, and open apps on your machine, is available in the Claude Desktop application on both macOS and Windows. It's in beta for the Pro, Max, and Ultra plans, so your Pro subscription qualifies; Team and Enterprise plans don't have access at this time. Inside the desktop app you can use it from two places: Claude Cowork and Claude Code. Because it's a beta capability that comes with risks, read Anthropic's Help Center article "Use Claude Cowork safely" before you turn it on.